A lost timesheet, an unreported termination, a bad punch and a week without a day off can each leave a trace in the hours data. The first two can show up as zero hours for a person who regularly works. A punch error is the near-certain cause of a day over 16 hours, although such a day is occasionally genuine. Seven straight working days raise a fatigue concern and, in some states, a premium-pay question. Anthropic's Small Business plugin flags all three patterns to the owner through its payroll-prep skill.